**We were lazy and used one connect token for both clusters of our Claude Enterprise MCP tunnel. One cluster is now stopped. Revoke the token right away?**

Keep it for now. A connect token that another install shares stays until you replace it on that other install, and the replacement comes after the final removal step, deleting the departing install's credentials. The tokens to revoke at this stage are the departing install's own connect token, when it has one to itself, and any setup token that it got. An Owner does the revoking, finding the tokens by name on the tunnel's page. From now on, give each install its own connect token, so that revoking one keeps the others connected.